**Q: I'm building a tool allowlist for our Claude Code hooks. I assumed the JetBrains plugin gives Claude a bunch of tools, including one for running code. Which names do I need?**

Just one. The plugin's built-in MCP server, `ide`, hosts several tools, but the model sees only `mcp__ide__getDiagnostics`, which is its name as hooks see it. That tool is read-only, and the JetBrains plugin does not expose a code-execution tool to the model.

The server's remaining tools are internal RPC that the Claude Code CLI uses for its own UI, such as opening diffs and reading selections. They are filtered out before the tool list reaches Claude.